**`No conversation found with session ID` in Claude Code**

`No conversation found with session ID: <session-id>` is the error Claude Code returns when you run `claude --resume <session-id>` and no saved transcript matches the ID you passed. After printing it, Claude Code exits with code 1.

```text
No conversation found with session ID: <session-id>
```

Common causes are a mistyped ID, a transcript deleted after the retention period, an attempt to resume on a different machine, and duplicate copies of a transcript that carry the same ID.